One adviser serves both a schoolteacher who has never read a bond prospectus and a former fund manager. A single paragraph about the quarter's markets would lose the first reader or bore the second.

Anthropic's client-report skill, found in the anthropics/financial-services repository, handles this in its market commentary step. It tells Claude to write a brief market summary tailored to the client's level of sophistication, in three parts:

- What happened in markets this quarter, in 2-3 sentences.
- How it affected the portfolio.
- Outlook and positioning rationale, in 2-3 sentences.

On language, the instruction reads: "No jargon for retail clients; can be more technical for sophisticated investors". The teacher's report therefore calls for plain wording, while the former fund manager's may be more technical. Both versions keep the same three parts and the same sentence limits.